Starting from the HTTP status, a failed deletion of an RBAC Group's Claude Code managed settings can be matched to a specific error code. Status 400 goes with two codes, `cmek_key_disabled` and `settings_history_limit_exceeded`. Status 403 goes with `sandbox_egress_restricted`. Status 404 goes with `rbac_group_managed_settings_not_found`, meaning the group has no such settings. These four, found in `error.details.error_code`, are the codes specific to Delete RBAC Group Claude Code Managed Settings in the Claude Code Managed Settings API (beta, Claude Enterprise only), which may return general HTTP errors too.